**Decision guide: the `/security-review` command or the GitHub action?**

Claude Code offers automated security review in two forms. The right one depends on when the check should happen and who it should cover.

**Choose the `/security-review` command when you want a check on demand.** You run it yourself inside a Claude Code session, at a moment you pick. The recommended moment is before committing significant changes.

**Choose the GitHub action when review should be automatic.** After installation and configuration, the action triggers each time a new pull request is opened. It reviews the code changes for security vulnerabilities and leaves inline comments on the pull request that describe the concerns it identified and the fixes it recommends.

**Choose the GitHub action when a whole team needs the same process.** Every pull request goes through a consistent security review, so code is checked for vulnerabilities before it merges. To set this up, open the repository's GitHub Actions settings, follow the step-by-step installation guide at https://github.com/anthropics/claude-code-security-review, and configure the action for your team's security requirements.

**Use both for production work.** The recommended practice pairs them: developers run `/security-review` ahead of significant commits, and the GitHub action is configured on all repositories that contain production code. Teams should also consider adjusting the action's filtering rules, which reduce false positives, to fit their own security requirements and the characteristics of their codebase.

Neither form replaces manual code review or the security practices you already follow.